**Timeline: from the first click to the first finding**

The sequence below follows an administrator who enables risk detection in the console of a self-hosted Claude Managed Agents server. Risk detection reviews chosen agents by running checks on their session content.

**Moment 1: entering the flow.** The administrator selects **Risk detection** in the console and clicks **Turn on risk detection**.

**Moment 2: narrowing the scope.** The next step is choosing agents. The administrator unchecks a throwaway test agent to leave it out and keeps the others.

**Moment 3: committing.** A click on **Turn on for all agents** completes the third and final step, and the first check starts with no delay. Content from recent sessions goes to the inference provider, and the resulting calls are charged to the administrator's organization.

**Moment 4: waiting.** The **Risk detection** page displays **Check running** for as long as the check lasts. Several minutes can pass in this state.

**Moment 5: results.** Once the check ends, the page has rows, one per pairing of a risk and an agent. High-risk rows come first.

**Moment 6: drilling down.** The administrator selects the top risk and then one of its sessions. Three things are now visible: the finding, the evidence, and a recommended fix.

**Moment 7: adjusting.** Later, the administrator decides that the test agent should be covered after all. The **More actions** (⋯) menu handles that: **Select agents** changes the set of reviewed agents. The same menu holds **Turn off risk detection**, which stops the checks if the team no longer wants them.